Anthropic's guide "Zero Trust for AI Agents" contrasts agentic ecosystems with static software supply chains. Agentic ecosystems often compose capabilities at runtime, loading external tools and agent personas dynamically, and this expands the attack surface beyond what traditional software composition analysis can handle. The guide adds that frontier models are very effective at recognizing the signatures of known, already-patched vulnerabilities in unpatched upstream components.